Halfway through typing his next request, a technical writer sees a report appear above the Claude Code prompt, asking whether `git reset --hard` should run. He presses `2`, and the command stays held.

The report comes from Blast Radius, a Claude Code mod that holds risky shell commands until the user decides. It draws either a side pane or, in narrow terminals, a band above the prompt. In that band, `1` or `2` works only while the input is empty, and his half-written request is still there. Once he clears it, the key works.

The keys are `1` for Proceed, which runs the command, and `2` for Cancel, which refuses it. In the pane he has two other ways to answer: click a button, or Tab to it and press Enter.